**Configuration that leaves Claude Desktop on its built-in SSH client**

A host that requires the device's OpenSSH client fails if the configuration keeps Claude Desktop on the built-in client. An unreadable value, such as one with a spelling mistake, leads to the card "Ask your admin to correct the sshTransport setting". An explicit value of `builtin` leads to a different card, "Ask your admin to change sshTransport from builtin to system-openssh". In both cases the setting to edit is `sshTransport`.